**Q: How does per-file review work in the Claude Code Migration Kit's translation step, and who fixes what the review finds?**

A: The prompt `prompts/04-translation-kickoff.md` assigns two adversarial reviewer agents to each translated file. They work in separate contexts, assume the translation is wrong, and touch nothing. Every finding has to cite a rule or a source line. A third reviewer rules on anything the two don't agree on, and its default is not-confirmed.

Changes are made by separate fix agents. They apply confirmed findings only, so a disputed finding that the third reviewer leaves unconfirmed isn't applied. When a fix agent can't fix a confirmed finding, it flags it.